A QA engineer wants Claude to read his team's bug tickets in Jira and the specifications kept in Confluence. He looks for each app by name in Anthropic's connectors directory, the catalog of links between Claude and outside tools, and is ready to conclude that neither is supported.

He is looking under the wrong names. The directory lists connectors rather than individual applications, so a single entry can cover several related tools. Jira and Confluence are both reached through the Atlassian connector, and he should look for Atlassian rather than either app by name. That one entry serves both his tickets and his specifications. With any other tool that seems to be missing, it is worth checking whether a broader entry covers it before deciding it has no connector.